**`client.beta.messages.tool_runner` with compaction turned on**

`client.beta.messages.tool_runner` in the Anthropic Python SDK (0.74.1 or later) accepts `compaction_control` beside its usual arguments and returns a runner to iterate over turn by turn. The Claude Cookbook tutorial of November 24, 2025 uses this pattern, where `MODEL`, `tools` and `messages` are defined earlier:

```python
runner = client.beta.messages.tool_runner(
    model=MODEL,
    max_tokens=4096,
    tools=tools,
    messages=messages,
    compaction_control={
        "enabled": True,
        "context_token_threshold": 5000,
    },
)

for message in runner:
    print(message.usage.input_tokens)
```

Compaction replaces the history with a summary once the threshold is exceeded. For Opus 4.6, server-side compaction is the recommended choice.